**Q: Before someone joins a call in my Zoom-based app, I'd like to check that their browser, device and network are ready. Is there anything in the Zoom plugin for a check like that?**

Yes, the Probe SDK Preflight Readiness Gate. This use case appears in the `zoom-general` skill of the partner-built Zoom plugin in Anthropic's knowledge-work-plugins repository. It adds browser, device and network diagnostics, along with a readiness policy, before Meeting SDK or Video SDK joins. The skills are `probe-sdk` together with either `zoom-meeting-sdk` or `zoom-video-sdk`. Its linked file is `use-cases/probe-sdk-preflight-readiness-gate.md`.